A design agency's IT lead, Farah, gets a question from a copywriter who uses Claude through the company's cloud provider at work. The copywriter also has a claude.ai login and has been thinking about creating a second user account on the Mac just to reach it.

A second operating-system account isn't needed for that. Claude Desktop on third-party (3P), the mode that runs on the organization's configured inference provider, and standard Claude Desktop, where users sign in to claude.ai, are two deployment modes. A user can switch between them in the same OS user account.

The exception is a device that an administrator has restricted to one deployment mode. If Farah wants agency Macs to stay on 3P only, that restriction is the control to apply. Until she applies it, the copywriter can move between the two modes.